**Where Claude Platform's OpenTelemetry API tracing gets enabled**

*API tracing for Claude: which package do I install?*

Installing a package is a step of the other form, SDK tracing. Claude Platform has two forms of OpenTelemetry tracing, and API tracing is the one you set up by adding a telemetry destination, meaning the place where traces are delivered. There are two ways to add a destination: through the Admin API, which is Claude Platform's API for organization management, or through the Console. The setup also includes a selection of workspaces, so decide which workspaces you want before you begin. Both routes and the workspace selection are documented at `https://platform.claude.com/docs/en/manage-claude/opentelemetry/api.md`.